A developer who maintains a recipe-planning app hears the same complaint from users: the weekly menu takes too long to appear. The app calls the Claude API, and she can't yet say whether she wants advice or a fix.

The `/claude-api latency-optimize` subcommand fits, because it is a workflow for cutting the time per completed task in code that calls the Claude API, and it treats whatever follows the subcommand as the request. She can type it bare and get a profile with suggested changes. She can name an idea, ask a question, set a target, ask for options or links only, or leave it to search unattended within a budget:

```
/claude-api latency-optimize try caching and a smaller model
/claude-api latency-optimize p90 under 10 s
/claude-api latency-optimize just list the levers
```

The response is the lightest one that serves the request, and she can change direction mid-conversation.